CSAT, the customer satisfaction score, and sentiment maintenance gauge the business impact of a Claude support chatbot using different data. CSAT usually comes from post-interaction surveys, and the goal is 4 out of 5 or higher. Sentiment maintenance relies on sentiment analysis tools applied at the beginning and the end of each conversation. It assesses whether Claude keeps or improves the customer's sentiment along the way, with a goal of doing so in 90 percent of interactions.